**`managedMcpServers` managed setting**

`managedMcpServers` is a managed setting that Claude Code 2.1.259 (September 2, 2026) added. It let an organization provide MCP (Model Context Protocol) servers of the HTTP or SSE type to every user. Each entry took the same shape as an entry in `.mcp.json`. One kind of entry was excluded: any entry that named a command to run was skipped.